Talking to a Claude model directly, without agent sessions or managed sandboxes, comes down to one endpoint of the Claude API: `POST /v1/messages`. A developer adding a conversational feature to an application would send messages to Claude there. That endpoint belongs to the Messages API, and the full specification for such direct model interactions is the Messages API reference.